MagicSchool, an AI copilot for K-12 educators and students that uses Claude, is profiled in an Anthropic customer case study that reports its scale in four measures. At the time of the case study, the platform had 7 million educators actively using it, served 13,000+ schools and districts, and had recorded over 100 million AI-powered engagements. It had also reached millions of students through teacher-guided AI interactions.